**We sellers talk loosely. If I tell Claude "high intent" or "engaged contacts", what does the Common Room contact-actions skill turn that into?**

The skill maps common phrases to contact filters. "High intent" becomes lead score percentile, intent topics, or the workspace's intent score. "Visited the pricing page this week" becomes contact web visits to /pricing in the last 7 days. "Attended the webinar" is filtered on activity type and date, or on the segment the list was saved to. "At ICP accounts" uses organization filters for the ICP, which is who your company sells to. "Engaged contacts" is the skill's example of an ambiguous signal, and for those Claude is told to propose a concrete filter and confirm it with you.